Finding which WhatsApp chats still need a reply, and then acting on them, can be done from Claude when the inbox is a TimelinesAI WhatsApp Business API inbox. The available follow-up actions are replying, sending approved templates, and labeling, assigning and closing chats. These functions belong to the Business API Inbox for WhatsApp plugin, which IniTech Software (TimelinesAI) makes.